**Reporting order for side-channel metrics**

The reporting order for side-channel metrics, the latency, cost and token figures recorded in an eval of a Claude-powered app, puts absolute values ahead of relative ones. A report opens with a line such as "19.8 s/turn, $0.031/call, 480 output tokens". Comparisons like "33% faster than baseline" come after it. The absolute value is what gets felt in production, while a bare percentage conceals whether the wait is 2 s or 20 s.